**I ran /chronology and, before extracting anything, it asked how my sources had been screened. What's going on, and what are my options?**

You reached Step 0 of the workflow, the privilege gate, which the claude-for-legal `/chronology` skill runs first, every time. Claude is told not to extract until you choose a privilege posture, meaning a statement of how far the sources have been screened for privilege. There are three choices. A is "All sources cleared", for sources you have already screened. B is "Mixed or not yet screened". C is "Abort — screen first", which pauses the skill so that you can screen the sources, then come back and re-run it.